Sam transferred into the finance team on Monday. His teammates use Claude in Excel without trouble, but his own attempt stops with an error at sign-in. The company connects the add-in straight to its cloud provider.

On a Bedrock, Vertex AI, or Foundry direct connection, a sign-in error in the Claude add-in for Microsoft 365 calls for two checks with the IT team. First, IT confirms that Sam's account is in the group assigned to the add-in. Second, if the organization requires it, IT confirms that his account is assigned to the add-in's enterprise application in Microsoft Entra ID, Microsoft's identity service. As a recent transfer, Sam asks IT about both, since group membership doesn't cover the enterprise application assignment where that is required.